# Troubleshooting: a forced tool call returns a 400 error on Claude Opus 5.6

**Symptom.** A Claude Messages API request with `tool_choice` set to `{"type": "tool", "name": "get_weather"}` succeeded on `claude-opus-5` and fails with a 400 error on `claude-opus-5-6`.

**Cause.** Forced tool use means a `tool_choice` type of `tool` or `any`. Claude Opus 5.6 rejects both, whatever the thinking settings. So do Claude Opus 5.5, Claude Sonnet 5.6 and 5.5, Claude Fable 5.2 and 5.1, and Claude Mythos 5.2 and 5.1.

**Fix.** Go back to `auto`. Every Claude model accepts it, and it leaves room for thinking or an explanation ahead of the call. The next step depends on why the call was being forced.

1. If one particular tool has to run, name it in a `user` message, as in the Python SDK request below. Claude Opus 5.6 can still reply with no call, so look for a `tool_use` block in the response before continuing.
2. If the concern was malformed arguments, turn on strict tool use (`strict: true` on the tool definition), which makes inputs match the schema.
3. If the tool only existed to get JSON of a fixed shape, use structured outputs.

```python
client = anthropic.Anthropic()

response = client.messages.create(
    model="claude-opus-5-6",
    max_tokens=1024,
    tools=tools,  # includes the get_weather definition
    tool_choice={"type": "auto"},
    messages=[
        {
            "role": "user",
            "content": "What's the weather like in London? Use the get_weather tool in your response.",
        }
    ],
)
```

**Side effect to expect.** A forced response on Claude Opus 5 begins directly with the `tool_use` block. Under `auto`, Claude Opus 5.6 may write a remark to the user first. To influence what that remark says and how it sounds, give instructions in the system prompt or include `<examples>` in the prompt.